**Q: I once ran `/ultrareview` on a pull request, waited for the cloud session to start, and only then had it fail over repository access. Does Claude Code still work that way?**

That was improved in Claude Code 2.1.248 (August 27, 2026). Since that release, `/ultrareview <PR#>` has checked before launch that the GitHub account connected to your Claude account can access the repository. When access is missing, it explains how to fix it, instead of failing after the cloud session starts.

```text
/ultrareview 123
```

Here `123` stands for your pull request number. The account being checked is the GitHub account connected to your Claude account, so that is the one that needs access to the repository.